**Q: What belongs in a tracking-sheet row when we catalogue the ways our code rewrites Claude conversation history?**

Four things belong there. With preserved thinking on the Claude API (Claude Fable 5.2 and Claude Sonnet 5.5, for example), each `thinking` block's signature is tied to the system prompt, tools and messages before it, so editing those invalidates later reasoning. For each confirmed edit, record:

1. The cause in the API's words, the `pattern`.
2. The site in the code.
3. The traffic class it occurs on.
4. Whether it is deliberate or accidental.

The last column decides the fix. Accidental edits are removed outright. Deliberate edits are replaced by their append-only form, which adds new content without changing anything already sent. Where no append-only form exists yet, measure the edit and then decide.